A connected ticketing tool began closing tickets that it shouldn't have, and Rosa, the support team's administrator, needed to shut off that one action. She started drafting a message that asked forty agents to quit and reopen the app.

That message isn't needed. In third-party (3P) deployments, which use the organization's own model provider, Claude Desktop v5.11492.0 (2026-11-12) made a connector tool set to `blocked` through device management take effect without a restart. Open sessions refuse the tool at the app's next configuration check, which happens every 10 minutes by default.

Rosa sets the tool to `blocked` in device management and allows for that interval, since the block isn't instant. The change covers connectors that the app itself connects to.